To have a Zoom bot mute itself as it joins a meeting, the Zoom plugin's guide to the Windows Meeting SDK uses four calls in order. First comes `meetingService->GetMeetingAudioController()`; after that the bot attaches a listener for audio events, joins VoIP, and mutes user 0, meaning itself:

```cpp
audioCtrl->SetEvent(new AudioEventListener());
audioCtrl->JoinVoip();
audioCtrl->MuteAudio(0, true);
```

Here `audioCtrl` is the pointer returned by that first call, an `IMeetingAudioController`. The sequence appears in the guide's advanced bot example, part of the partner-built Zoom plugin in Anthropic's knowledge-work-plugins repository.